While tidying up after a reorganization, engineering manager Dmitri finds an automation account that nobody on his team recognizes. He wants to learn who set it up and who changed it last, so that he can ask them about it.

Three read-only String attributes in the `anthropic_service_accounts` data source, part of the public-beta Anthropic Terraform provider, record the actor behind each event. `created_by_actor_id` identifies the actor that created the service account, `updated_by_actor_id` the one that last updated it, and `archived_by_actor_id` the one that archived it. Each value is a tagged ID, prefixed with `user_` or `svac_`.

```hcl
data "anthropic_service_accounts" "all" {
  include_archived = true
}

output "actors" {
  value = [for sa in data.anthropic_service_accounts.all.items : {
    name        = sa.name
    created_by  = sa.created_by_actor_id
    updated_by  = sa.updated_by_actor_id
    archived_by = sa.archived_by_actor_id
  }]
}
```

Dmitri sets `include_archived` to true because archived accounts are left out by default.